`updated_at.gte` and `updated_at.gt` are the only update-time filters on the Claude Compliance API's remote session list, `GET /v1/compliance/apps/sessions/remote` (remote sessions run in the cloud). There is no `updated_at.lt` or `updated_at.lte`. Either supported filter also depends on `order_by=updated_at`; an `updated_at` filter sent without it gets a 400 `invalid_request_error`:

```text
updated_at filters require order_by=updated_at, which takes updated_at.gte and updated_at.gt.
```